A customer support manager at a furniture retailer built a Claude project for drafting replies and shared it with the whole company. He has since taken another job and been removed from the organization. Leila, one of the agents, relies on that project and wonders where to look for it.

She should open the "Team" tab. In a Claude Team or Enterprise organization, a project that a removed member had shared with the entire organization appears there, and the remaining members keep access to it. What each person can do depends on their permissions, which determine whether they can view the project or edit it.

Had the manager kept the project private, the result would differ: other members cannot access a private project after that member's removal.